**Which model ID did the pricing lookup use? (TypeScript Agent SDK)**

Per-model usage entries in result messages of the Claude Agent SDK for TypeScript are keyed by a raw model string, which might be an alias or an ID specific to one provider. The pricing lookup works from a canonical model ID, and that ID can differ from the key. With Claude Code v2.1.218 or later, a `ModelUsage` entry can expose it in the optional `canonicalModel` field.

```typescript
function pricedAs(usage: ModelUsage): string | undefined {
  return usage.canonicalModel;
}
```